**Image block (Claude API)**

An image block carries an image in the content of a Claude API user message, alongside text blocks. Its `type` is `"image"`, and for base64 data its `source` holds `type`, `media_type` and `data`. In this Python content list, `image_bytes` is the base64-encoded string of a PNG file, and a text block follows with the question:

```python
[
    {
        "type": "image",
        "source": {
            "type": "base64",
            "media_type": "image/png",
            "data": image_bytes,
        }
    },
    {
        "type": "text",
        "text": "What do you see in this image?"
    }
]
```